Names are matched narrowly, but ports are left open unless you specify one, when self-hosted Claude Managed Agents decides whether a Model Context Protocol (MCP) host is allowed. A subdomain needs its own entry, since a listed hostname covers only itself. A bare hostname, meanwhile, exposes all of that host's ports to anyone who can save an agent. On a host shared with other services, append the port, so the entry in `mcp.allowed_hostnames` reads `mcp.example.com:443`.